**Pattern-armed adversarial checks in math-olympiad**

Pattern-armed adversarial checks are how the verifier in math-olympiad, Anthropic's Claude Code plugin for competition math, examines a proof. The verifier does not ask "is this correct?" but poses targeted challenges instead. The plugin's README gives two examples: "does this accidentally prove RH?" (RH being the Riemann Hypothesis) and "extract the general lemma, find a 2×2 counterexample".